Pricing and retention for the Claude Code Analytics API are both short to state. Calls to it are free. Historical Claude Code analytics data is retained and stays accessible through the API, and no deletion period has been specified for it. Access still requires Admin API credentials, such as a Console Admin API key or an access token with the `org:admin` scope.